Paying more does not buy a larger context window or a higher max output within this group of Claude models, since 1M tokens of context and 128K output tokens (the synchronous Messages API limit) are common to all four. The spread is in cost per million input/output tokens. At the low end, from $0.10/$0.50, is Claude Haiku 5.5. Next come Claude Sonnet 5.6 at $2/$10 and Claude Opus 5.6 at $4/$20. The top price, $8/$40, belongs to Claude Fable 5.2.